**A teammate's pull request puts an Anthropic token inside the Terraform provider configuration. What's the actual risk?**

A saved Terraform plan would hold it. That applies to any API key or token written into the `provider "anthropic"` block, so ask for it to be removed. On the Claude API, a block without secrets looks like this:

```hcl
variable "organization_id" {
  type = string
}

provider "anthropic" {
  organization_id = var.organization_id
}
```

The credential then comes from outside the block: `ant auth login` at a terminal, or a Workload Identity Federation profile selected with `ANTHROPIC_PROFILE` in a pipeline. Even when neither works and an API key is the only option for this beta provider, the key still stays out of the block.